**Four requests, four outcomes for earlier reasoning**

Suppose the same long chat is sent to `claude-opus-5-6` four ways. The only difference is the use of `clear_thinking_20251015`, the context editing strategy that decides which `thinking` blocks from previous assistant turns Claude still receives. Context editing is in beta on the Claude API and works on all supported Claude models. In Python it is configured through `client.beta.messages.create(...)`, with `betas=["context-management-2025-06-27"]` and an `edits` array inside `context_management`.

| Request | Entry in `edits` | Thinking retained |
| --- | --- | --- |
| 1 | none | The model's default; Claude Opus 4.5 and later keep all prior thinking |
| 2 | `{"type": "clear_thinking_20251015"}` | Last 1 turn |
| 3 | same type, `"keep": {"type": "thinking_turns", "value": 2}` | Last 2 turns |
| 4 | same type, `"keep": "all"` | Every block |

Requests 1 and 2 look alike and are far apart. Naming the strategy and leaving out `keep` applies `{type: "thinking_turns", value: 1}` on any model, even one whose own default retains everything. Only a request that omits the strategy falls back to the per-model default.

Requests 3 and 4 show the two legal forms of `keep`: a `thinking_turns` count N that must exceed 0, or the string `"all"`.

The prompt cache follows the last column. Thinking that stays in context preserves the cache, which allows hits and lowers input token costs. Removing thinking invalidates the cache at the spot where the removal happens. Request 4 therefore yields the most cache hits, while requests 2 and 3 give some up to free context window space. The sibling strategy, tool result clearing (`clear_tool_uses_20250919`), invalidates cached prefixes whenever it clears content.